**`content_scan` states and serve requests**

While content scanning is on for a Claude Enterprise organization, a version's `content_scan` decides whether members can get the plugin when that version is served, and how the Plugins API answers a request to serve it.

| `content_scan` | Withheld? | Serve request |
| --- | --- | --- |
| `null` | No | Allowed |
| `completed`, `assessment` `pass` or `warn` | No | Allowed |
| `processing` | Yes | `409 scan_pending` |
| `completed`, `assessment` `fail` or `unknown` | Yes | `400 scan_failed` |
| `errored`, `reason` not `scan_unavailable` | Yes | `400 scan_failed` |